**Q: If my Claude Code mod redraws its pane while someone is halfway through typing in an `Input`, doesn't that wipe their text? I assumed I had to hold off on redraws.**

You don't need to hold off. When your `ui.render` hook (the hook that returns what the pane shows) runs again mid-typing, the `Input` text field keeps what the user has typed, provided the hook passes the same `value` prop on every run. A field that is always drawn with `value: ''` is therefore safe to redraw.

A changed `value` has the opposite effect: Claude Code replaces the user's text with the new one. Pass a different `value` only when you want to overwrite what is in the field.